**Release status of IP allowlisting**

IP allowlisting, which lets a Claude Platform or Claude Enterprise organization accept covered requests only from trusted IP ranges, is in beta. While the beta lasts, both its settings and its behavior can change. It is available under the organization's agreement with Anthropic, for example the Commercial Terms of Service and the Service Specific Terms.